Reviewing a colleague's pull request, a platform engineer named Hana sees approval rules written as empty braces and wonders whether fields were forgotten.

Nothing is missing. In the Anthropic Terraform provider's `anthropic_beta_bedrock_agent` resource, a Managed Agents agent on Amazon Bedrock, a `permission_policy` block accepts three optional attribute objects: `always_allow`, `always_ask` and `auto`. The schema lists no nested fields for any of them. The same three objects appear in the `permission_policy` blocks under `tools.mcp_toolset.configs`, `tools.mcp_toolset.default_config` and `tools.memory_toolset_20261030.configs`, which cover single MCP tools, the defaults for an MCP server and single memory tools.

```terraform
tools = [
  { mcp_toolset = {
    mcp_server_name = "tickets"
    default_config  = { permission_policy = { auto = {} } }
    configs         = [{ name = "lookup", permission_policy = { always_allow = {} } }]
  } },
  { memory_toolset_20261030 = {
    configs = [{ name = "memory_write", permission_policy = { always_ask = {} } }]
  } }
]
```

The names `tickets` and `lookup` are examples.